**Two legacy tiers in our router: do they need two different targets?**

*Our old routing table sent some jobs to `claude-1.2` and others to `claude-instant-1.1`. I assumed the Claude 1 entry maps to an Opus model and only the Instant entry maps to Haiku. Correct?*

Anthropic recommends one target for both: `claude-haiku-4-5-20251001`. That ID is the recommended replacement for all four Claude 1 models, `claude-1.0` through `claude-1.3`, and for all three Claude Instant models, `claude-instant-1.0` through `claude-instant-1.2`. None of the seven maps to an Opus model. All of them were retired on November 6, 2024, so requests to either of your old entries fail on the Claude API. Following the recommendation, both rows of the routing table end up with the same model ID. Test each job type against it to measure how it performs on your tasks.